Whenever Rashid demonstrates his expense-review agent from the anthropics/agent-sdk-workshop repository, he types the same request, and it always works. A coworker tried something slightly different and got a poor answer that Rashid had never seen.

The repository's agent README template asks authors for a wider spread under "Good test prompts". It calls for four kinds:

- The default task
- A variation that tests a different path
- Something that should be easy
- Something that should be hard

Rashid writes one of each for his agent. The default task is "Review this week's expense reports." The variation is "Review only the reports with missing receipts." The easy prompt asks for the total of a single report, and the hard prompt asks which of two near-identical dinner claims is a duplicate. Anyone reading his README can now exercise the agent beyond its usual request.